**Q: My srt `filterRequest` callback allows a request and adds a header, but plain-HTTP calls come back 403. What's going on?**

That is the default in the Anthropic Sandbox Runtime (srt). `network.allowPlaintextHeaderSet` lets an allow decision set headers on plain-HTTP requests, and it is off by default because such a header would travel in cleartext.

While it is off, an allow decision that carries `setHeaders` is refused with 403 and nothing is forwarded. This applies to every request the proxy receives in cleartext, an absolute `https://` URI included. The callback's second argument reports `scheme: 'http'` for these requests, so your code can recognise them.

An allow without `setHeaders` is unaffected, and header removals always apply.